**What's the difference between `meetingsdk-web` and `meetingsdk-web-sample` on Zoom's GitHub? The names are nearly identical.**

One is the library and the other shows it in use. According to the list of official Zoom repositories in the Zoom plugin from Anthropic's `knowledge-work-plugins` repository, `zoom/meetingsdk-web` is the NPM package for embedding Zoom meetings. The second, `zoom/meetingsdk-web-sample`, is the Web SDK sample for the Meeting SDK, and it covers both Component View and Client View. If you want the package to add to a project, look at `meetingsdk-web`. If you want example code for either of the two views, open `meetingsdk-web-sample`.